# Questions and answers before relying on skill and plugin scanning

**What is it, and where is it offered?**
Skill and plugin scanning checks third-party skills and plugins for malicious content when someone uploads or edits them. Enterprise plans have it, in Claude, in Claude Cowork, and in Enterprise plugin marketplaces.

**Do we need to switch it on?**
Possibly not. It is on by default for any Enterprise organization that hadn't chosen a setting before October 2, 2026. To see or change the setting, go to **Organization settings > Plugins & skills** at claude.ai/admin-settings/skills and open the "Policy" tab, where the control is named **Skill and plugin security scanning**.

**Who is allowed to enable it?**
Owners and Primary Owners can turn it on when it is off.

**Does it add to the bill?**
No. Once it is on, all new skill and plugin uploads and edits are scanned automatically at no extra cost.

**Are any Enterprise organizations excluded?**
Yes. Scanning doesn't apply where the organization uses customer-managed encryption keys (CMEK), zero data retention (ZDR), or HIPAA configurations. In those organizations, skills and plugins install without the added scan.

**Will enabling it break skills that teams use today?**
It won't. Skills and plugins present before scanning was turned on are outside its scope and keep working, which also means they have not been checked by it.

**Does a pass prove that a skill is safe?**
A pass says only that the scan found no sign of an item built to misuse its access. Choose what you add with care regardless of the result.